**T1: heap buffer overflow in `parse_alpha`**

T1 is the first threat that the agent recorded in the Claude Cookbook recipe "The vulnerability detection agent" (April 22, 2026; Python Claude Agent SDK; claude-opus-4-7). It concerns canary.c, a demo file with planted bugs. At canary.c:8-9, `parse_alpha` copies up to 4095 bytes into a 32-byte `malloc` buffer with no bounds check. The refined threat model rated the impact critical, meaning remote code execution as the invoking user, and the likelihood high, because a single crafted file reaches the bug.